`Turn.attachments` is the structured slot on a trace turn (one message in a case's recorded conversation) where the claude-api skill's eval format stores an output artifact. Each artifact goes there once. The runner does not also screenshot it into a separate file, and it does not rely on a fenced block in the response text. In the full viewer, `build-report.mjs`, a turn that has attachments loses its inline-render toggle, which leaves the slot as the single source for that artifact.

```json
{"role":"assistant","content":"...","attachments":[{"kind":"html","ref":"baseline/out/case_3.html"}]}
```